Running a Zoom session from a Windows console program involves four setup calls, a message loop and two cleanup calls. Setup begins with `CreateZoomVideoSDKObj()`, whose result is an `IZoomVideoSDK*`, and continues with `sdk->initialize(params)`, `sdk->addListener` with a delegate, and `sdk->joinSession(context)`. The program then processes Windows messages so callbacks can fire. Once the loop ends, it calls `sdk->leaveSession(false)` followed by `sdk->cleanup()`. This sequence is the Zoom Video SDK console example in `windows-message-loop.md`, part of the Zoom plugin for Claude.